In the Virtual Claude Code Workshop, which Anthropic presents with Tenex, Claude Code is shown on a real codebase instead of a to-do app. The example is a fintech merchant console that attendees have never seen, paired with a real ticket. The change is planned before a single line of code is written, and the whole demonstration is presented as one continuous workday rather than a tour of features.